**Office hours notes: middleware with the Anthropic Java SDK**

These notes cover four topics raised by Java developers. In the Java SDK a middleware is an interceptor: it runs code, calls `nextClient.execute(request, requestOptions)` to pass the request on, and runs more code when the response returns.

**Order of two interceptors.** One attendee registers `.addInterceptor(first).addInterceptor(second)`, with a logger as `first` and a timer as `second`. The timer ends up inside the logger. On the way out the logger acts and then the timer. On the way back the timer acts and then the logger.

**Which calls get refusal fallback.** The SDK's refusal-fallback middleware, once registered, resends a request that ended in `stop_reason: "refusal"` to a fallback model. It works on the beta Messages client, which Java spells `client.beta().messages()`. An attendee comparing notes with other teams collected the remaining forms: `$client->beta->messages` for PHP, `client.Beta.Messages` for both Go and C#, and `client.beta.messages` for Python and TypeScript. Streaming requests can still return the refusal unretried.

**A timer that missed the resend.** Someone had registered the timer ahead of the refusal-fallback middleware and expected a separate measurement for the fallback call. The resent request travels only through middleware registered later than the refusal-fallback middleware, so an earlier timer is not invoked for it. Registering the timer after the fallback middleware fixes that.

**Supplying an HTTP client.** Java takes a replacement through `ClientOptions.builder().httpClient()` at client creation. Python code sets `http_client` for the same purpose, and TypeScript code sets `fetch`.